Elena wants her agent to run whenever a new order lands in her print shop's system. After the setup interview she finds the idea written up as a later step, with no request made for it, and wonders whether something failed.

Nothing failed. The primitive map in the launch-your-agent skill defers three Claude Managed Agents primitives to NEXT-DIRECTIONS entries. Webhooks cover event-driven runs or unattended monitoring, and the founder's backend subscribes to them. Dreams come up when memory will grow messy. Self-hosted sandboxes come up for compliance or residency needs.

The skill gives "deferred" a precise meaning: the item lands in the Next-directions column of the overview page and does not become an API call that day. Elena's event-driven trigger falls under webhooks, so it is recorded as a NEXT-DIRECTIONS entry and left out of the launch calls.